**The one-frame limit on image-encoded Zoom RTMS screen shares**

One frame per second is the ceiling when a Zoom RTMS screen share is delivered as JPG (`codec` 5) or PNG (`codec` 6), lower than the 5 fps allowed for those formats in RTMS video. The overall `fps` range is 1 to 30, and the third codec choice is H.264 (`codec` 7). Sharpness is set with `resolution`, where 1, 2, 3 and 4 stand for SD, HD, FHD and QHD, and `content_type` 3 marks the data as RAW_VIDEO. These are the screen share parameters from the partner-built Zoom plugin's manual WebSocket example in anthropics/knowledge-work-plugins.

```javascript
{ content_type: 3, codec: 6, resolution: 3, fps: 1 } // PNG, FHD, 1 fps
```